A language-tutoring app streams Claude's replies while tools look up vocabulary. Very occasionally a stream ends with an API error, and the developer is puzzled to learn that a message thread is involved, since her code never asked for one.

The app uses the tool runner, the beta Claude SDK helper that runs tools and handles the request and response cycle. Wherever message threads are available on Claude Platform, the runner uses one by default. In rare cases a response doesn't match its schema. Models later than Claude 5.5 can signal that with the stop reason `schema_enforcement_failed`, but inside a message thread some streams end with an API error in this case. The tutoring app's streaming code should be prepared for that error. The thread is only a default, and the runner can also be run without one.